Can a cheaper model handle support tickets as well as an expensive one? A finance analyst reviewing per-ticket spending wants evidence. Anthropic ran `/claude-api hillclimb`, a Claude Code command that searches over models, effort levels and prompts, on a customer support benchmark, starting from Opus 4.8 at its default (high) effort. It first tried Opus 5 at low effort with prompt-audit applied, which strips outdated instructions, reaching 98.9% train accuracy at 2.6 cents per ticket. Sonnet 5 at low effort cost 1 cent per ticket, but accuracy fell to 88.9%. After reading failing tickets, Claude added routing rules and a refund-cap cross-reference to the prompt, restoring Sonnet 5 to 98.9% at the same cost. On 14 held-out tickets, the final configuration scored 90.5% against the original setup's 78.6%, at about one fifth the cost.